The `cold-start-interview` skill of the ai-governance-legal plugin, in Anthropic's claude-for-legal GitHub repository, includes an install scope check that comes before the orientation. If the working directory is inside a project and is not the user's home directory, the skill tells Claude to warn once that the plugin may be project-scoped and able to read files only in that directory. Claude is then to ask for confirmation: continue with project scope and move files into the folder, or pause to reinstall user-scoped following QUICKSTART.md. In the home directory the check is skipped silently.